A construction project lead asks for the current delivery schedule and wonders how a months-old chat remark is weighed against yesterday's email announcement. The last three steps of the six-step workflow in the knowledge-synthesis skill cover this. The skill belongs to the enterprise-search plugin in Anthropic's knowledge-work-plugins repository, and these steps follow Deduplicate, Cluster and Rank.

Step 4, Assess confidence, is written as "freshness × authority × agreement." Freshness is how recent a result is, authority depends on the type of source, and agreement is whether sources concur. The skill includes this because "Not all results are equally trustworthy." Step 5, Synthesize, produces a narrative answer with attribution, so the lead can see where each claim came from. Step 6, Format, chooses the detail level appropriate to the result count, using the skill's tiers of 1-5, 5-15 and 15+ results.